A reranker, in Voyage AI by MongoDB's product line, receives a query together with a list of documents and gives the documents back ranked by relevance to that query. The method for these models is `rerank()`. Four rerankers are offered, `rerank-3`, `rerank-3-lite`, `rerank-2.5`, and `rerank-2.5-lite`, and every one has a context length of 32,000 tokens. Voyage AI is the third-party embeddings provider that Anthropic's documentation uses as its example for Claude Platform developers.